`evaluated_permission` is a field on the `agent.custom_tool_use` event in Claude Managed Agents, the event an agent emits to request a custom tool call. An orchestrator, the process that reads the session's stream and runs such calls with its own credentials, should execute directly only when the value is `'allow'`. The values `'ask'` and `'deny'` need different handling. In TypeScript the guard is `event.evaluated_permission === 'allow'`.